Dev has just installed a contractor-payments plugin in Claude for the catering business he co-owns. Before trusting any answer about what the business owes its event staff, he wants to be sure that the link works and that Claude is looking at the account he thinks it is.

The Wingspan plugin for Claude has a component named `connect` for this check. It checks the Wingspan connection and reports who it is signed in as. Its description names three occasions for running it: after installing the plugin, after re-authorizing, and whenever the user wants to confirm that Claude is reading the right Wingspan account. Dev's case is the first of these. He runs `connect`, reads the identity that it reports, and compares it with the account he meant to use.